# Test Plan: An Internal Wrapper for Claude Tag Bundle Credentials

This plan covers a wrapper library that adds, updates and deletes Bundle credentials through the Claude Tag API (beta, Claude Enterprise organizations only). All paths are relative to `https://api.anthropic.com/v1/organizations/claude_tag/bundles/{bundle_id}`.

**Group 1: adding**

1. Send `POST /credentials` with `display_name`, `allowed_hosts` and `auth`, once with the optional `path_prefixes` and once without. Expect the new credential in each response.
2. On that object, assert that `type` equals `bundle_credential`, `id` starts with `apc_`, `bundle_id` matches the Bundle and `read_only` is a boolean, which is `true` for a read-only credential. A Java SDK version of the test gets the type from `_type()`.

**Group 2: refused input**

3. Try three bad values for `display_name`: a blank string, a name that spans two lines and a name containing `sk-ant-`. Each breaks a rule.
4. Build `bearer` credentials, which add HTTP headers to Claude's request, using each forbidden header name: `Connection`, `Content-Length`, `Host`, `Keep-Alive`, `TE`, `Trailer`, `Transfer-Encoding` and `Upgrade`. Add one name that begins with `Proxy-`, since that whole prefix is forbidden.
5. After each refusal, confirm that no credential was added. The API stores nothing when it refuses any field, so the wrapper needs no cleanup for a partly saved credential.

**Group 3: changing and removing**

6. Confirm that the wrapper's update call uses `POST /credentials/{credential_id}` and hands back the updated credential from the response.
7. Call `DELETE /credentials/{credential_id}` and compare `bundle_credential_id` in the response with the ID that was sent. That field is `bundleCredentialId` in Java, `bundleCredentialID` in PHP and `BundleCredentialID` in C# and Go.